A platform team that wants filesystem isolation and network isolation for Claude Code, applied at the operating system level, is looking for the sandboxing feature. Permissions are listed as a separate control, and in the rough rollout sequence from Claude Academy's AI-native SDLC playbook a team handles permissions first and turns to sandboxing as the next step.